**I thought the `bedrock-runtime`-only thing was a quirk of Fable and Mythos. Sonnet 5.6 isn't affected, is it?**

It is affected. On Amazon Bedrock, Claude Sonnet 5.6 and Claude Opus 5.6 are both served on the `bedrock-runtime` endpoint only, as Claude Fable 5.2 and Claude Mythos 5.2 are. That holds unless Anthropic's docs add Mantle for the 5.6 models.

In practice, read the documentation page for `bedrock-runtime` and check its limits before relying on a feature with Opus 5.6 or Sonnet 5.6. One limit of that endpoint concerns automatic prompt caching: a top-level `cache_control` returns a 400 there, so explicit cache breakpoints are needed.